Fear of an outage is what makes teams slow to patch, and the fix is to make a bad patch cheap to detect and reverse through automated tests, canary deployments, and fast rollback. With quick rollback or rebuilding in place, teams can confidently allow agents to ship more patches. Closing a ticket does not prove that a vulnerability has been removed, so the fix has to be checked on the running system. Anthropic's Michael Moore sets out this reasoning in "Seven security projects for defenders to start now" (December 18, 2026).